**Q: I read that complex spreadsheets should be broken up when Claude Skills generate them. I take it I have to chop up my slide decks and PDF reports too?**

That advice is about Excel. The Claude Cookbook notebook "Claude Skills for financial applications" (October 15, 2025) reports that PowerPoint and PDF generation with Claude Skills is very reliable for complex content. For complex Excel dashboards, by contrast, it advises several focused workbooks instead of one complex file, such as `financial_pnl.xlsx`, `balance_sheet.xlsx` and `kpi_dashboard.xlsx`, and it recommends 2-3 sheets per workbook. These observations come from the authors' testing. The notebook's code is Python and sends beta Skills requests to `claude-sonnet-5-5`.